**How is the work poll for a self-hosted sandbox addressed on Google Cloud? I can't tell where my project and workspace go.**

Both belong in the URL path. On Google Cloud (Anthropic managed), the beta Poll for Work request authenticates with an access token printed by `gcloud`:

```bash
curl https://claude.googleapis.com/v1/projects/$ANTHROPIC_GOOGLE_CLOUD_PROJECT/locations/global/workspaces/$ANTHROPIC_GOOGLE_CLOUD_WORKSPACE_ID/invoke/v1/environments/$ENVIRONMENT_ID/work/poll \
    -H 'anthropic-version: 2026-10-21' \
    -H 'anthropic-beta: managed-agents-2026-04-01' \
    -H "Authorization: Bearer $(gcloud auth application-default print-access-token)"
```

The host is `claude.googleapis.com`, the location segment is `global`, and the usual `/v1/environments/$ENVIRONMENT_ID/work/poll` path follows `/invoke`. Polling is ordinarily handled by the pre-built environment worker in Anthropic's SDKs and CLI, so you don't have to send this request directly.